Rosa's platform team has a release process unlike anyone else's, with its own order of steps and firm ideas about which tools each step may touch. She has been gluing shell scripts around Claude Code commands, and the glue is getting brittle. What she really wants is an agent of her own design.

The Agent SDK is the best option for building custom agents for your own workflows. Agents built with it are powered by Claude Code's tools and capabilities, so Rosa starts from what Claude Code can already do. The Agent SDK gives her full control over orchestration, tool access, and permissions, which covers both the sequence of steps and the limits on each one. If she only wanted several full Claude Code sessions running in parallel and visible on one screen, background agents would do; a fully custom workflow calls for the Agent SDK.